The SDK tool runners for Claude Managed Agents (beta) can act on each custom tool call's permission outcome for you, so you do not have to write the `allow`, `ask` and `deny` handling yourself. This support is in Python SDK 2.16.0, TypeScript SDK 1.16.0, Go SDK 2.17.0 and later versions. Environment workers in those same versions handle the logic too. Older tool runners and environment workers can run denied calls.